# Design note: reading and tidying the Claude Code session picker

The session picker is the interactive list of saved conversations in the Claude Code CLI. It opens with `/resume` inside a session or with a bare `claude --resume` from the shell. Its behavior falls into four parts.

**Row labels.** A row uses the first label that exists, in this order: the name the user set, the AI-generated session title, a conversation summary, and finally one of the user's prompts. A copy made with `/branch` or `--fork-session` gets a session ID of its own, so it is listed separately from the original.

**Actions on a row.** The highlight moves with `↑`/`↓` or `k`/`j`. `Space` previews the highlighted session, and `Ctrl+V` does the same on terminals that don't capture it as paste. `Ctrl+R` renames the session, `Enter` resumes it, and `Esc` leaves the picker or search mode.

**Scope.** Three shortcuts act as toggles:

| Shortcut | First press | Second press |
| :- | :- | :- |
| `Ctrl+A` | All projects on this machine | Current repository |
| `Ctrl+W` | All worktrees of the repository | Current worktree |
| `Ctrl+B` | Current git branch only | All branches |

`Ctrl+W` is shown only in repositories with multiple worktrees.

**Archiving.** An archived session is hidden from the list. `Ctrl+E` archives or unarchives the highlighted session when the keyboard hints show `ctrl+e`, and `Ctrl+S` shows or hides archived sessions when the hints show `ctrl+s`. Restoring a session combines the two: reveal it with `Ctrl+S`, highlight it, and press `Ctrl+E`. Archiving does not preserve the transcript, which Claude Code still deletes under its retention sweep rules.